**Q: My university gave me a Claude login. Is that basically the same thing as a Claude Pro subscription?**

No. A university-provided account under Claude for Education belongs to a different category of product. Claude for Education is one of Anthropic's commercial products, and your account is tied to the Claude for Education partnership that your university has with Anthropic. Other commercial products include Claude for Work and the Anthropic API. Claude Pro is a consumer product, alongside Claude Free and Claude Max, and the consumer category also covers accounts on those three plans when they use Claude Code. When you look for information on how your account's data is handled, read what applies to Claude for Education, since material about the consumer plans describes a separate set of products.